**I administer our company's Claude Team plan. If I want these cards off in the mobile apps, is it the same setting I'd use for the web?**

It is. On Team plans, admins can turn off the quiz, translation, and link cards in the Claude iPhone and Android apps with the same setting that they use for the cards on the web. Anthropic states this in its claude.com changelog entry "Quiz, translation, and link cards on mobile." Team is one of four plans, along with Free, Pro, and Max, on which the mobile cards are generally available in the latest app version.